**I'm new to the Anthropic Terraform provider and just listed our telemetry destinations. Where do the trace settings for each one show up, and what's in there?**

Look at `items.traces` in the `anthropic_beta_telemetry_destinations` data source. It holds a destination's settings for the traces it receives, in four attributes:

- `content_mode` (String): what the exported spans contain.
- `enabled` (Boolean): whether the destination receives traces.
- `endpoint_url` (String): the full URL that the API posts traces to, or `null` if the destination has none.
- `max_content_bytes` (Number): the most bytes of content in one exported span, or `null` if only the API's maximum applies.

All four attributes are read-only in this data source, so they report the settings rather than set them.